**Manual start of RTMS in a Zoom meeting**

Manual start is the second way to begin RTMS (Real-Time Media Streams) in the RTMS bot example of the Zoom plugin, a partner-built Claude plugin in anthropics/knowledge-work-plugins. Inside the meeting, the host clicks **Apps**, selects the RTMS app, and then clicks **Start RTMS**. According to the example, this fires the `meeting.rtms_started` webhook, which is the same event that the REST trigger `POST /meetings/{meetingId}/rtms` produces.